**`/model` in Claude Code says "Org default." I never set that. Where does it come from?**

It comes from your organization's admins. Claude Code 2.1.196 (June 29, 2026) added support for organization default models, which admins set in the org console. The chosen model shows up in `/model` labeled "Org default", or in some cases "Role default".

The label appears when you haven't picked a model yourself, which matches your situation. If you are the admin and want a default model for colleagues who haven't chosen one, the org console is the place to set it. Those colleagues can then open `/model` in Claude Code 2.1.196 or later to see it.